# Questions a product manager asks about Continue with Claude

**What does the user get?**
Someone without an account in our application can sign up with Claude while adding our connector in Claude. The offer appears as **Continue with Claude** in a dialog box, shown when the person adds the connector from the Connectors Directory or from a chat suggestion.

**Do engineers build one integration for the directory and another for suggestions?**
No. Wherever the dialog box is displayed, the request that Claude sends to our authorization server is the same, so the work is done once.

**Our listing is a Community listing. Is that enough?**
It isn't. The connector needs a Verified listing, and that listing has to be published with exactly one server address.

**Who on our side has to be involved?**
We need someone with the Admin role in a Claude Console organization. We also need a homepage on a domain whose control we can prove, so whoever runs the domain should expect a request. Finally, we must control our authorization endpoint and login page, and that holds even when a vendor hosts them for us.

**Can I promise this for a production launch?**
Be careful with that promise. Signing in with Claude is a Beta Service, meaning prerelease software, and it might not be suitable for production use. Endpoints, parameters, and behavior can all change while the beta lasts.

**Which terms apply?**
It is provided under our agreement with Anthropic, for example the Commercial Terms of Service, together with the Service Specific Terms.